# Renaming a Java tool class without changing the tool that Claude sees

A team has a class called `OrderLookup` that serves as a tool for the Claude API. It is registered with `addTool(Class<T>)` on the builder of the beta `MessageCreateParams` class in the Anthropic Java SDK, which derives the tool's JSON schema from the class. The team wants to rename the class to `OrderLookupTool`, and its dispatch code compares `toolUseBlock.name()` with `"order_lookup"`.

The rename alone would break that comparison. By default, a tool's name is the simple name of its class converted to snake case, so the new class would become `order_lookup_tool`. The refactored class pins the old name and tidies its schema at the same time:

```java
@JsonTypeName("order_lookup")
@JsonClassDescription("Look up the status of an order. Use when the user gives an order number.")
static class OrderLookupTool {

    @JsonPropertyDescription("The order number, e.g. A-1042")
    public String orderNumber;

    @JsonIgnore
    public int callCount;

    @JsonProperty
    @JsonPropertyDescription("The warehouse region to search")
    String region;
}
```

Five annotations are at work:

1. `@JsonTypeName` replaces the derived name, and the SDK uses its value as written. The dispatch code keeps working.
2. `@JsonClassDescription` puts a description of the whole tool into the schema. This is where the team explains when and how the tool should be used.
3. `@JsonPropertyDescription` attaches a detailed description to a single parameter.
4. `@JsonIgnore` keeps `callCount`, a `public` field used only for bookkeeping, out of the parameter schema. It works the same way on a `public` getter method.
5. `@JsonProperty` brings `region` into the schema although the field isn't `public`. A non-`public` getter method can be included with it too.